While tracing how a research agent's notes evolved, Tomasz finds an older version of one document still listed in the history, but its text is gone. He wonders whether he has hit a bug.

A redaction would explain it, and the Claude Compliance API activity feed can show whether one happened. The `platform_memory_version_redacted` activity type records that a historical version of an agent memory document was redacted. Redaction scrubs the stored content of that one specific version, and the version itself continues to exist in the history. An entry that remains while its content has disappeared is therefore the expected result.

```
GET /v1/compliance/activities?activity_types[]=platform_memory_version_redacted
```

Tomasz looks through the results for a record whose `memory_version_id` matches the empty version, then reads `actor` to see who redacted it.